**Q: Short sessions are fine but long ones fail since we went from 0.17.0 to 0.20.0 of self-hosted Claude Managed Agents. Model traffic goes through a corporate proxy. Related?**

It can be. If a model gateway, proxy, or inference provider refuses compaction requests, long sessions fail after an upgrade from 0.17.0 or earlier unless you configure `compaction.summary_triggers`.

Check whether your proxy is refusing those requests. If it is, list each model ID under `compaction.summary_triggers` with a token count that's 60% of that model's context window. As an arithmetic example, a model with a 200,000-token context window gets 120,000. Calculate the number separately for each model, based on its own window size.